**Q: I'd like to reload plugins in a long session, but I don't want to throw away the prompt cache. Any safeguard in the TypeScript Claude Agent SDK?**

There is one. Version 0.3.268 of the TypeScript Claude Agent SDK added `hold_on_cache_impact` to the `reload_plugins` control request. With it, a reload that would invalidate the session's prompt cache is held instead of applied.

From TypeScript, you pass the option to the `reloadPlugins` method of `Query`, in this form:

```ts
Query.reloadPlugins({ holdOnCacheImpact: true })
```

The name is spelled differently at the two levels. The method option is camelCase `holdOnCacheImpact`, while the field on the control request is snake_case `hold_on_cache_impact`.